**Q: I've been writing numerical Python for years and I'm about to start contributing to pyvar. Before I add the Pyvar Arch Compute plugin to Claude, what does its skill actually explain?**

The `pyvar-arch-compute` skill, which comes with the Pyvar Arch Compute plugin in the Claude marketplace, explains how the pyvar compute workers are built. Its description names three pieces of that design: the Numba Monte Carlo kernel, GARCH fitting done with SciPy, and task dispatch through Celery. The material takes the form of architecture notes for people who contribute to the pyvar codebase at github.com/fibtecltd/pyvar, so a new contributor working on the compute workers is within its intended audience.